**Q: A colleague told me the Claude Code startup guide has agents handling about 80% of the development lifecycle. Did she remember that correctly?**

She did. The second principle in "The Claude Code guide for startups" (August 20, 2026) is "Automate the tedium," which says agents own the mechanical 80% of the lifecycle so engineers spend their time on the cases that need judgment. The guide reports that many of the founders interviewed were explicit about this split. It also found two specific patterns at these startups. AI was more tightly integrated across their SDLC (software development lifecycle) stages than at other companies, and they used more purpose-built agents designed to take recurring tasks end-to-end.